June 2026 is both the training data cutoff and the reliable knowledge cutoff of Claude Mythos 5.2, the model offered to verified organizations. The latter term means the date up to which a model's knowledge is at its most extensive and reliable. Claude Fable 5.2 and Claude Haiku 5.5 share the June 2026 reliable knowledge cutoff. Claude Opus 5.6 and Claude Sonnet 5.6 reach four months further, to October 2026.